A team picking a model for automatically summarized chats through Amazon Bedrock's Messages API can choose among Claude Opus 4.7, 4.8, 5 and 5.5; Claude Sonnet 5 and 5.5; Claude Fable 5 and 5.1; Claude Mythos 5 and 5.1; or Claude Haiku 5.5. Claude Opus 5.6 and Claude Sonnet 4.6, for instance, are not on this list, and Managed Agents is not listed there either. The list covers threshold compaction, in beta, and excludes the bedrock-runtime variant.